**Q: I assumed my repository's Git hooks fire whenever Claude Desktop commits or pushes for me. After "Continue in cloud," though, my Git LFS files weren't there. Why?**

That assumption is out of date. Claude Desktop v2.42304.0 (2026-10-15) changed the Git operations that the app runs for you in Code so that they no longer run repository Git hooks. The change covers the commit and stash around a branch switch, the in-folder branch switch, and the push behind "Continue in cloud".

For repositories that use Git LFS, push the LFS objects from a terminal before you continue in the cloud. Checks that live in your hooks are also skipped during these app-run operations.